`results.jsonl` holds the per-case results of an eval run during hill-climbing of a Claude-powered app. The analyzer subagent, which proposes the next change, receives the file's train-split rows, each carrying the case's full `grade` dict, together with the matching transcripts. From these it picks the cases doing worst on the round's target metric, adds a couple doing best for contrast, and identifies the behavior to fix.